A finance team's engineer wrote code that pastes the entire metric glossary and refund policy into every prompt, though most questions never touch them. Anthropic's article "Building agents: When to fold subagents into your main agent loop" advises against having code retrieve and paste this kind of context into prompts. It says knowledge bases are the right fit for reference material an agent needs only some of the time. Facts such as policies, metric definitions, and product specs can be delivered in either of two ways. They can sit behind a search or lookup tool that the model calls when it needs them, or they can ship as reference files inside a skill. The engineer could put the glossary behind a lookup tool and remove the pasting step.